Catching a harmful prompt before Claude ever receives it requires a screening step between the end user and the Claude API. In that arrangement, every prompt an end user submits is examined first, ahead of being passed on to Claude. Anthropic recommends this as one of its Advanced Safeguards for API deployments, and the tool that performs the screening is a moderation API.